A developer building a recipe assistant reads Claude's replies over raw HTTP and renders them word by word. Her parser crashes now and then on a small message that holds no text and belongs to no part of the answer. The log shows it arriving between the start of a text block and the first piece of text.

That message is a `ping` event. When a Claude Messages API request sets `"stream": true`, the response comes back as server-sent events (SSE), and the stream can include any number of pings dispersed throughout the response:

```sse
event: ping
data: {"type": "ping"}
```

A ping carries only its `type`, so there is nothing in it to add to the recipe text. Her parser should accept `ping` wherever it appears and move on to the next event, without assuming a fixed count or position.